"No suitable user-defined conversion" is a compiler error covered in the Virtual Method Implementation Guide, part of the Windows Meeting SDK skill in the partner-built Zoom plugin (GitHub repository anthropics/knowledge-work-plugins). According to the guide, the error means that a listener method's signature does not exactly match the method declared in the Zoom SDK interface, for example because of a wrong parameter type or a missing `const`. The fix is to copy the signature exactly from the SDK header file. That copy must preserve four things: the `const` qualifiers, pointer versus reference (`*` versus `&`), the parameter order and the return type.